A language-tutoring app has called the Claude API with the same key for two years. The team recently limited its organization to the public addresses of its servers, and a developer proposes closing the ticket about that old key.

The ticket should stay open. IP allowlisting, the beta feature that the team turned on, controls where a key works by accepting covered requests only from listed IP ranges. It puts no limit on how long the key keeps working, so the old key remains usable from any listed network.

A Claude Platform organization has two ways to address key lifetime. One is to set a short key expiration. The other is to move to Workload Identity Federation, which uses short-lived tokens instead of keys. Taking either step is safer than depending on the allowlist alone.